Kwame keeps a spreadsheet of his charity's Slack workspaces and channels, copied from what Slack displays. He wants to match those rows to the records of Claude's settings and is unsure which identifiers correspond.

The beta Claude Tag API has two objects for the identifiers Slack shows: `BetaClaudeTagSlackChannelIdentifiers` for a channel and `BetaClaudeTagSlackWorkspaceIdentifiers` for a workspace. These values are Slack's own and are not identifiers of the API. The workspace object has a string field, `workspace_id`, which is Slack's identifier for the workspace and starts with `T`:

```json
{"workspace_id": "T0123ABCD"}
```

Kwame can join his spreadsheet on these Slack values. He should keep them in a separate column from the API's identifiers so that the two kinds are not confused.